Priya maintains the review rules for a logistics company's repository, and the same list of lead reviewers appears in six rules. Whenever the list changes she edits all six and usually misses one.

Claude Approvals, which reads `.claude/approvals.yml` to decide who has to approve a pull request, lets her define the value once. She names it under the `locals` key at the top of the policy file and writes `"@name"` wherever it belongs. To copy a whole map into a rule, she lists it under the rule's `use` key. A local can hold text, a number, `true` or `false`, a list, or one map.

```yaml
version: 1
locals:
  leads: [acme/leads, "!pr/authors"]
  lead_review:
    verdict: { claude: comments, seats: [{ count: 1, from: "@leads" }] }
rules:
  - purpose: "Routing changes take one lead."
    paths: ["routing/**"]
    use: ["@lead_review"]
```

The edit applies once it is merged into the default branch.